**Q: How does dsar-response in privacy-legal deal with matter workspaces?**

The dsar-response skill in anthropics/claude-for-legal, which drafts Data Subject Access Request responses, checks `## Matter workspaces` in the practice-level CLAUDE.md. For in-house users the default is disabled (`Enabled` is `✗`), so the skill uses practice-level context and the matter machinery stays invisible.

When workspaces are enabled and no matter is active, Claude is told to ask which matter applies. You answer by running `/privacy-legal:matter-workspace switch <slug>` or saying `practice-level`. The skill then has Claude load the active matter's `matter.md` for matter-specific context and overrides, and write outputs to:

```
~/.claude/plugins/config/claude-for-legal/privacy-legal/matters/<matter-slug>/
```

Another matter's files are never to be read unless `Cross-matter context` is `on`.